Nadia records programming tutorials and opens each video by launching Claude Code. The banner at startup shows the folder she is in, and that path contains the account name on her computer. She has been blurring that corner by hand in her video editor.

Claude Code can leave the path out. When the environment variable `CLAUDE_CODE_HIDE_CWD` is `1`, the working directory is hidden in the startup logo, which is useful for screenshares and recordings where the path exposes an OS username. Nadia records on Windows, so she sets it in PowerShell before launching:

```powershell
$env:CLAUDE_CODE_HIDE_CWD = "1"
claude
```

That assignment lasts for the current terminal session. For every launch, she can add `"CLAUDE_CODE_HIDE_CWD": "1"` under the `env` key in `~/.claude/settings.json`.